Clearing a Safety Case and confirming one call for different category lists in Enterprise Frontier Safeguards (beta). If reviewers find nothing wrong across the messages that Anthropic asked them to investigate, their response file names zero categories, either by omitting the key or like this:

```json
"determination": "no_violation",
"policy_categories": []
```

A confirmed case uses `violation` and needs at least one and at most four confirmed entries in `policy_categories`, with no duplicates. The field that holds this whole-case judgment, and accepts only those two values, is the top-level `determination`.